A museum's tour-route builder is pinned to a Claude model released before Opus 4.6 and Sonnet 4.6. The developer wants it to reason about gallery closing times before proposing a route and has pencilled in 500 tokens for that, with a response limit of 1,000.

On these older models the Claude API turns on extended thinking with `"type": "enabled"` and `budget_tokens`, the token allowance for thinking. Two rules apply: the budget must be at least 1024, and it must be less than `max_tokens`. A budget of 500 is under the minimum, and a limit of 1,000 cannot fit a valid one, so both numbers have to rise:

```json
"max_tokens": 4096,
"thinking": {"type": "enabled", "budget_tokens": 1024}
```

Newer models use adaptive thinking: `budget_tokens` is deprecated on Claude Opus 4.6 and Sonnet 4.6, and returns a 400 on Fable and Mythos 5/5.1/5.2, Opus 4.7 and later, and Sonnet 5 and later.